Before removing a Claude Tag authorization server, find out whether its current bundle can be chosen again, since not every bundle is offered on reconnection. A missing bundle, or a dialog with no **Access bundle** list at all, means that the server must be placed in a different one. You can check without touching the server, because another dialog shows the same choices and can be closed with **Cancel**. On the **Federated agent access** page, go to **Cloud roles** and click **Connect an AWS role**.